On create, `injection_location` resolves differently depending on whether it appears at all in a Claude Managed Agents environment-variable vault credential sent through the API. The field chooses whether the secret is substituted into request headers, bodies or both.

| What the create request sends | Result |
|---|---|
| No `injection_location` | header and body enabled |
| `{"header": true}` | header only |
| `{"body": true}` | body only |

Once the object is present, every field missing from it defaults to `false`. These rules cover creation; an update merges fields individually.